**`aia-generation` and the seed assessment structure**

The `aia-generation` skill in Anthropic's ai-governance-legal plugin instructs Claude to follow the structure learned from the seed impact assessment whenever that structure is present in the practice profile. The seed is a reference assessment the plugin reads during its first-run cold-start interview. As the skill puts it, "The point is that this assessment looks like the other assessments this team produces." If no structure was captured, a default one is used.